Code w/ Claude 2026 Tokyo was recorded, and the recordings are available to replay. They cover keynotes, demos and conversations with the teams behind Claude. The event's agenda spanned a Founder stage, a Builder stage and workshops, starting with check-in and breakfast at 08:30 Japan Standard Time and ending with a closing reception scheduled until 18:00.